**Setup scripts in Claude Tag**

A setup script in Claude Tag is configured by an admin on the environment that a Slack channel's sessions run on. Whatever the script installs is already in place when each session in that channel starts. It is the counterpart of a workspace setup script that a Claude Code user keeps on their machine. Setup that belongs to a single repository should be written as install steps in that repository's `CLAUDE.md` instead.